**How to request revenue and close workpapers from the sox-testing skill**

These steps use the sox-testing skill from the finance plugin in Anthropic's knowledge-work-plugins repository, which supports SOX 404 control testing.

**1. Name the control area and the period.** The skill's usage line is `/sox <control-area> <period>`, so two requests for 2024 look like this:

```
/sox revenue-recognition 2024
/sox financial-close 2024
```

**2. Check the revenue test steps.** The Revenue Recognition template has five: verifying sales order approval and authorization, confirming delivery/performance evidence, testing recognition timing against contract terms, verifying pricing accuracy to the contract or price list, and testing credit memo approval and validity.

**3. Check the close test steps.** Financial Close likewise has five. They verify that account reconciliations are complete and timely, test journal entry approval and segregation of duties, verify that management reviewed the financial statements, test consolidation and elimination entries, and verify that the disclosure checklist was completed.

**4. Compare the output with the skill's list.** The final step of the workflow tells Claude to provide six items:

1. Control matrix for the selected area
2. Sample selections with methodology documentation
3. Testing workpaper templates with pre-populated test steps
4. Results documentation template
5. Deficiency evaluation framework (if exceptions are identified)
6. Suggested remediation actions for any noted deficiencies

The fifth item depends on exceptions having been identified, and the sixth addresses deficiencies that were noted.

**5. Send the material for review.** The skill warns that it gives no audit or legal advice and that qualified financial professionals should review workpapers and assessments before use in audit documentation.